At the end of a long refactoring day, Viktor has his lead agent in Claude Code wind down a helper. An error shows up, and he assumes the helper is still running and needs to be stopped a second time:

```text
The confirmation could not be written to team-lead's inbox.
```

His assumption is wrong. In a Claude Code agent team, the teammate approves a shutdown request and confirms that to the lead by writing to the lead's mailbox file. This error covers only that confirmation. The shutdown approval itself took effect, and the teammate exits. What's missing is the notice to the lead.

That sets it apart from `Failed to write the shutdown request to <name>'s inbox — nothing was sent`, where the request never reached the teammate at all.